A team's code audit service already spreads work across parallel agents, yet its reports contain unconfirmed claims and miss whole areas. The developer has been spot-checking results by hand.

Anthropic's orchestration mode example for the Claude API names three quality patterns in the description of its custom `Workflow` tool, the tool that runs subtasks as parallel agents. Listing them there gives the model techniques to reach for when planning.

Adversarial verification addresses the unconfirmed claims: a second wave of agents checks the first wave's findings against the original material. A completeness critic addresses the gaps: one agent hunts for what the others missed. Multiphase sequencing suits larger jobs: understand, design, implement and review run as separate workflow calls, and results are read between phases.

The patterns are prose in the tool's `description` string. The tool's schema still takes only `subtasks`, so the audit service adds them by editing that text.